While inspecting a saved Terraform plan, the maintainer of a documentation-sync agent finds the GitHub token in it. This is a surprise, because the token only feeds an argument meant for secrets on the agent's Claude Platform deployment.

In the Anthropic Terraform provider (`anthropics/anthropic`), secrets for vault credentials and for a deployment's GitHub repository go in write-only arguments, whose names end in `_wo`. The leak comes from the variable that supplies the argument: a saved plan records the value of every variable that isn't ephemeral. Declare each variable that feeds a `_wo` argument with `ephemeral = true`:

```hcl
variable "github_token" {
  type      = string
  ephemeral = true
}
```

Saved plans, and any state or plan artifacts in CI, still need to be treated as secrets after this change.